Placing an upload at `/mnt/session/uploads/config.json` in a Claude Managed Agents (beta) sandbox means passing the value `/config.json` when mounting the file, whatever the SDK language. The name under which that value is passed depends on the language. A capital first letter marks the C# and Go version, `MountPath`. A lowercase first letter with a capital P marks the Java and PHP version, `mountPath`. Python keeps the default spelling with an underscore, `mount_path`.